Gold labels for evaluating and improving an extraction skill can come from the clinical reviewer who accepts or rejects each row of extracted values. For that reason, Claude is instructed to preserve those decisions, on the condition that the run takes place inside a pipeline that captures accept/reject. The instruction appears in Step 4, review output, of clinical-note-extract, the clinical note extraction skill in the healthcare plugin of Anthropic's GitHub repository anthropics/healthcare.